**Worked example: watching the prompt cache in the Claude Agent SDK (Python)**

Prompt caching stores the unchanging start of a request, called the prefix, so that later calls pay less for it. The Claude Agent SDK caches the system prompt and tool schemas automatically after the first call, with nothing to configure, and subsequent calls with the same prefix pay a reduced input token cost for that part.

The effect shows in the run metrics. Every `ResultMessage` holds `.total_cost_usd` and `.usage`, which between them report cost, input and output tokens, cache reads, cache writes and turn count. Since `receive_response()` always yields `ResultMessage` last, `messages[-1]` is the event to inspect. This loop sends one query twice with the same `ClaudeAgentOptions` object, `expense_options`, which describes an expense agent with one custom tool:

```python
for i in range(2):
    async with ClaudeSDKClient(options=expense_options) as client:
        await client.query("Coffee, $6")
        messages = [m async for m in client.receive_response()]
    usage = messages[-1].usage or {}
    print(
        f"Run {i + 1}: cache_creation={usage.get('cache_creation_input_tokens', 0):>5} "
        f"cache_read={usage.get('cache_read_input_tokens', 0):>5} "
        f"input={usage.get('input_tokens', 0):>5}"
    )
```

One execution, made after earlier calls with the same options, printed:

```
Run 1: cache_creation=38728  cache_read=66272  input=    4
Run 2: cache_creation=  659  cache_read=95025  input=    4
```

Run 1 already has substantial cache reads because those earlier calls had warmed the cache. Starting cold, the first run would show mostly `cache_creation_input_tokens` and the second mostly `cache_read_input_tokens`.

The 659 in Run 2 is expected. The tool-calling loop makes multiple API requests for each query, and each request extends the cached prefix. Cache creation therefore stays above zero on repeat runs, but it should shrink while cache reads grow.